Pre-visit prep and in-visit review are the hardest part of chart review in primary care, the moments "when clinicians need instant clarity on what's changed and why it matters." That description, and the statement that the Clinical Insights chart summary feature was built to tackle exactly that part of the work, came from Kyna Fong, who is CEO and Co-Founder of Elation Health, the maker of the electronic health record that contains the feature.